Teams that want help from Claude with recruiting, onboarding, performance reviews, compensation analysis or policy guidance can find a plugin aimed at that work in the Claude marketplace on claude.com. Its description reads, in part, "Maintain compliance and keep your team running smoothly," and groups those five areas under the term people operations, which it says the plugin streamlines. The plugin is named Human Resources, and an "Add to Claude" button on the listing is the way to add it.